**Q: Which headers do I use to verify an incoming Zoom webhook?**

Two headers are involved, according to the webhooks preflight runbook in the Zoom plugin from Anthropic's knowledge-work-plugins repository. The first is `x-zm-signature`, which you verify using the raw request body, meaning the original bytes as they arrived. The second is `x-zm-request-timestamp`, which the runbook says to use and to check, rejecting requests whose timestamps are stale. The timestamp value also forms part of the string that gets signed, alongside the raw body. The runbook adds a warning for this step: do not re-serialize parsed JSON to use as signature material.